1080 x 1920 is the size for Stories, Reels and TikTok placements, while 1200 x 628 covers the right column and miscellaneous slots. Feed ads come in two shapes, with 1080 x 1350 for portrait and 1080 x 1080 for square. These placement sizes are the ones listed in `reference/ad_copy.md`, the ad copy reference for the ad-manager skill in Anthropic's Small Business plugin.